# Questions about teammate permissions in Claude Code agent teams

These answers concern Claude Code's agent teams, an experimental feature enabled with `CLAUDE_CODE_EXPERIMENTAL_AGENT_TEAMS=1`. The lead is the main session. In-process teammates are opened from its agent panel, and split-pane teammates each have a pane.

**Which key changes a running teammate's mode?**
`Shift+Tab` cycles it. Press it inside the pane of a split-pane teammate, or while viewing the session of an in-process one. The in-process teammate looks at its mode when its next turn begins, and it may run in the lead's mode instead.

**The status bar says Manual, so why did my in-process teammate edit without asking?**
The lead is likely in `acceptEdits`, `auto`, or `bypassPermissions` mode. Unless it is in plan mode, an in-process teammate adopts the lead's mode in those three cases, whatever its status bar displays. Press Enter on the agent panel's `main` row and put the lead in Manual mode too. From then on the lead asks, along with any other teammate set to Manual.

**My lead uses `dontAsk`. What do new teammates use?**
They start in Manual mode. Split-pane teammates of a lead in `dontAsk` or Manual mode need Claude Code v2.1.317 or later for this.

**I allowed npm commands with `--allowedTools`. Why aren't they approved in a split pane?**
That flag isn't passed to split-pane teammates, so anything allowed through it alone has no pre-approval there. Supply the rules under `permissions.allow` when you start the lead:

```bash
claude --settings '{"permissions":{"allow":["Bash(npm *)"]}}'
```

For that session, the rule covers the lead and each split-pane teammate.